Someone who has connected 10 or more services to Claude may want a say in how those connectors enter each conversation, because controlling their loading makes Claude more accurate and efficient. The control for this is called Tool access. It determines both the timing and the manner of connector loading, it is chosen per conversation, and it is offered to every user of Claude, Cowork, Claude Desktop, and the Claude Mobile apps for iOS and Android.